**Can I pass null to turn async tools off?**

*My serializer writes unset fields as null, so my Claude Managed Agents (beta) create-session body contains `"async_tools": null`. I figured null means off, but I get a 400.*

The API doesn't accept `null` for this field, which is why creation fails with status 400. There are two accepted ways to create a session without async tools. One is to leave `async_tools` out of the body entirely, which means configuring your serializer to skip it. The other is to disable it explicitly:

```json
"async_tools": {"type": "disabled"}
```

With either approach, the response has `{"type": "disabled"}`.